An infrastructure engineer, Wei, suspects that his team's long agent sessions are not getting much out of prompt caching. He wants to see how many tokens went in and out, how many came from the cache, and how many went into building cache entries.

The beta Claude Managed Agents session usage snapshot, `BetaManagedAgentsSessionUsageSnapshot`, reports these in four optional fields:

- `input_tokens`: total input tokens consumed across all turns.
- `output_tokens`: total output tokens generated across all turns.
- `cache_read_input_tokens`: total tokens read from prompt cache.
- `cache_creation`: tokens used to create prompt cache entries, broken down by cache TTL (time to live).

The first three are numbers in int64 format, while `cache_creation` is a `BetaManagedAgentsCacheCreationUsage` value. Wei compares `cache_read_input_tokens` with `cache_creation` to see how much reading his sessions do relative to cache writing.